A fleet-maintenance app uses an agent on Claude Haiku 5.5 to work through truck service records over dozens of steps. At each step it recaps its progress at length. Nobody reads the recaps, and costs climb as the job goes on.

The remedy is to ask for shorter answers in the prompt, for example: "After each record, reply with one line giving the truck ID and the service due."

Two pricing facts make this pay. Output tokens cost five times input tokens on Claude Haiku 5.5, Claude Sonnet 5.5, Claude Opus 5.5, Claude Fable 5.2, and Claude Fable 5.1. And in an agent loop, every token the model writes comes back as input on every later turn, so a long recap at step three is paid for again at each step after it. Lowering `max_tokens` is no substitute, because the model cannot see that cap.